Sofia selected three repositories for her session: the app she's changing and two shared libraries for reference. The session started, but one library is missing.

Her company uses Claude Code self-hosted environments (public beta on Team and Enterprise plans), where a runner inside its network clones repositories and executes the session. On a runner with no `checkout` hook, the git host can refuse the access check for a repository the session only reads from. The runner then skips it, starts on the remaining repositories, and logs a line naming the refusal:

```text
[runner:warn] could not access context source
```

With the runner's own git credentials, a skip can follow repository not found, no credentials for the host, or failed authentication. With `--use-anthropic-git-proxy`, it follows `access denied by the git proxy`, and the line says `blocked by the git proxy`. Before v2.1.274, these refusals failed the session start.